Sometimes a plugin marketplace check cannot validate anything at all: the archive or repository is unreadable, or `marketplace.json` is absent, malformed or beyond a limit. The report from the Plugins API (open to Claude Enterprise organizations without HIPAA readiness enabled) describes such a failure in `manifest_error` and identifies it with a stable value in `manifest_error_code`, for example `marketplace_sync_manifest_not_found`. In every other case both fields are null. Validate Plugin Marketplace Archive returns them in its `PluginMarketplaceValidationReport`.